**I've got node and npm working for Promptfoo. Is there anything else to install before I try the custom scorers in the claude-cookbooks summarization suite?**

Two more packages are needed, both on the Python side. The custom evaluations in the Promptfoo suite of the claude-cookbooks summarization guide depend on `nltk` and `rouge-score`, and both must be installed for those evaluations to run properly. One command installs them:

```
pip install nltk rouge-score
```

The custom evaluations in question are the scripts `bleu_eval.py`, `rouge_eval.py` and `llm_eval.py`. These two packages come in addition to node.js and npm, which Promptfoo itself requires.